A conference organizer wants her mail script to ask an AI what each message is about and get back a tidy object rather than a paragraph she would have to pick apart.

In Anthropic's Email Agent Demo, listeners (TypeScript files that react to email events) do AI-powered analysis with `context.callAgent<ResultType>()`. It takes three fields:

```typescript
const result = await context.callAgent<ResultType>({
  prompt: "Your prompt with email content",
  schema: {
    type: "object",
    properties: { field: { type: "string" } },
    required: ["field"]
  },
  model: "haiku" // or "sonnet" or "opus"
});
```

The `prompt` carries the question and the email content. The `schema` describes the result object with `type: "object"`, its `properties` and the `required` names. The `model` is `"haiku"`, `"sonnet"` or `"opus"`. She replaces `field` with whatever she wants returned, such as a topic.